**Q: I'm getting partial pieces of agent output from Claude Managed Agents and I'm not sure what they look like. What's inside one of these content fragments?**

Each fragment is a `BetaManagedAgentsDeltaContent` object in the beta Sessions API. Its `type` is `"content_delta"`, and its `content` field holds a `BetaManagedAgentsTextBlock`. That block has `type: "text"` and a `text` string whose minimum length is 1, so the text is never empty.

```json
{
  "type": "content_delta",
  "content": { "type": "text", "text": "Hello" }
}
```

The block is a partial element of the content array, typed like the element itself. It has the same shape that the buffered `agent.message` carries in its `content`. An optional `index` number says which entry of the array the fragment belongs to.